**Will our Bedrock developers be blocked once we roll out the gateway settings?**

*We're about to push managed settings that point Claude Code at our Claude apps gateway. A few people use Amazon Bedrock through an environment variable. What does everyone see on rollout day?*

It depends on how each developer connects. Once the managed settings file with the login keys (`forceLoginMethod` and `forceLoginGatewayUrl`) is on a machine, a developer who hasn't completed the gateway sign-in sees a message that administrator policy requires a Cloud gateway sign-in. They run `/login`, press Enter on the **Cloud gateway** screen, and finish signing in through the browser.

Your Bedrock users are the exception. Developers who select a cloud provider through an environment variable such as `CLAUDE_CODE_USE_BEDROCK` don't need the gateway sign-in.